**Does anything check the Claude Security plugin's patches before I see them, or is it just one agent's output?**

A second agent checks them. Before the Claude Security plugin in Claude Code delivers a patch for a finding, an agent that is independent of the patch's author reviews it. The reviewer does two things. It runs your project's tests when it can, so a test run isn't guaranteed for every patch. It also reads the diff on its own terms, looking for anything new that the change might introduce. Applying the patch is still up to you afterward, and each one should go in its own pull request so that it can be reviewed and tested separately.